An operations director at a commercial insurer finds that the AI review tool holds every flawed request for more information. Her organization would rather have certain requests denied automatically, and she asks a developer how to change that.

In the Prior Authorization Review Skill of Anthropic's anthropics/healthcare repository, the change is an edit to `references/rubric.md` that enables Strict Mode. The default, Lenient Mode, pends problem cases. To switch, the developer changes the decision table's Action column from PENDING to DENY in three places: provider NPI not verified, invalid codes, and required criteria NOT_MET. Then the developer updates Step 3 of "How to Apply These Rules" so the instructions match the table. Claude is told to read the rubric before any decision, so the edited file sets the current policy. Recommendations still require professional review before they become final.